Apache 2.0 is the license that covers the open-source runtime which Anthropic announced on Sep 28, 2026 as an option for self-hosted sandboxes in Claude Managed Agents (public beta). The runtime in question is NVIDIA OpenShell. A team checking the licensing terms of OpenShell before using it with Claude Managed Agents will find it described in the Claude changelog as "open source under the Apache 2.0 license".